"Resource belongs to another organization" is the error with which the Anthropic Terraform provider, since version 0.2.0 (2026-12-15), stops `plan`, `apply` and `destroy` after `organization_id` and the credentials are changed to another organization. State stays as it was. Before that version, Terraform dropped organization-level resources such as workspaces from state and created them again in the new organization. The check isn't possible when `organization_id` is `unchecked`, for RBAC groups and their members, or for a resource that an earlier version created and nothing has updated since.